**Q: I'm reviewing a teammate's Zoom Contact Center iOS integration. They say the lifecycle methods for a service are just `login` and `logout`. Is that the whole set?**

A: No, that is half of it. The Zoom plugin for Claude, a partner-built plugin in Anthropic's knowledge-work-plugins repository, includes an iOS reference map in its contact-center skill, and the map gives four service lifecycle methods for the Zoom Contact Center iOS SDK, listed in this order:

- `initializeWithItem`
- `login`
- `logout`
- `fetchUI`

Your teammate's list leaves out `initializeWithItem` and `fetchUI`. The map files all four under "Service lifecycle", apart from interface methods such as `sharedInstance` and `getCampaigns`.